`new_version.id` in this Claude Python SDK example is the ID of a freshly published version of a custom Agent Skill. Using it as `"version"` in the Skill's entry under `container["skills"]` pins a Messages API request to that upload, whereas `"latest"` always takes the most recent version. The uploaded folder must hold the Skill's full file set.

```python
from anthropic.lib import files_from_dir

client = anthropic.Anthropic()

new_version = client.skills.versions.create(
    skill_id="skill_01AbCdEfGhIjKlMnOpQrStUv",
    files=files_from_dir("financial_skill"),
)

container = {
    "skills": [
        {
            "type": "custom",
            "skill_id": "skill_01AbCdEfGhIjKlMnOpQrStUv",
            "version": new_version.id,
        }
    ]
}
```